**Side by side: stripping thinking versus sending `drop_block`**

Suppose a product keeps a client-side compaction scheme that replays recent turns after a summary, on a model with preserved thinking such as Claude Haiku 5.5. The `thinking` blocks in those turns are signed against the uncompacted history and no longer match. Without the `compact-2026-09-04` beta, two remedies leave the scheme in place.

| | Strip | `drop_block` |
|---|---|---|
| Mechanism | The harness removes thinking from retained turns | The failing blocks are dropped |
| Form | Explicit, deterministic and recorded | One field |
| Reasoning lost | The same | The same |

The two are equivalent in effect, so neither saves reasoning that the other loses.

Availability can settle the choice. On a platform that does not offer the preserved-thinking controls, the opt-in `drop_block` test does not apply, and a 400 from the check is handled by stripping the thinking, retrying, and recording and persisting the strip.

The other two remedies replace the scheme: server-side compaction or context editing where the product can use them, or simple compaction, which sends a summary plus the new turn and replays nothing older.

Replacement is not automatically necessary. To price the current scheme, run the unchanged harness with `drop_block` in the eval runner's configuration, never in production code. That run is also the before number for the append-only form that the beta provides (on-demand compaction), which is one more scheme to measure by the same method.